The `client_id` field comes with no matching secret in self-hosted Claude Managed Agents. It belongs to an entry of `agent_identity.wag.authorization_servers`, the list of OAuth authorization servers used for workload authorization grants, and it is set if the authorization server needs a registered client. It has no default. The client is authenticated by the agent identity signing key, which is the key that signs agent tokens, so no client secret is involved.